An inline visual from Claude is a diagram, chart or tool built from what the user has provided. Claude can draw on the context of the conversation, on uploaded files, or on what it knows about the user. A student who brings lab data, lecture notes or a difficult problem can get a chart to dig into, a map of how the ideas connect, a quiz or a correction built around that material. The feature is in beta for all plans on claude.ai web and the desktop apps, not yet on mobile.